**Measuring whether co-browsed form help works**

To compare form completion with and without a co-browsing agent, an app can record the form (`formType`), whether help was asked for (`assistanceRequested`) and at which step (`stepWhereHelpRequested`), how many seconds the help lasted (`assistanceDuration`), and the total seconds taken (`timeToComplete`). It also logs `fieldsModified`, `validationErrors` and `completionRate`, where 0 means abandoned and 1 means completed. The Form Completion Assistant use case of the partner-built Zoom plugin, in Anthropic's knowledge-work-plugins GitHub repository, gathers these in a `metrics` object and reports them as the `form_completion` event:

```javascript
analytics.track("form_completion", metrics);
```